**Testing speed settings as combinations**

An app built on the Claude API responds too slowly, and the team already has an eval. They could switch the model in round one, adjust `effort` in round two and alter thinking in round three. That sequence never measures the three settings jointly, and it never stacks other changes on the strongest configurations. Both jobs belong to a dedicated latency search, which is the method to reach for instead of relying on the one-change-per-round hill-climb loop when cutting latency is the goal.